For the Python notebook in the Claude Cookbook's Claude and MongoDB RAG tutorial (March 2024) to reach its database, the IP address of the machine running it has to be whitelisted. Proof-of-concept projects can whitelist 0.0.0.0/0 to admit any IP. The cluster itself comes from four actions: sign in or register for a free account, choose "Database" on the left, click "+Create," and after deployment click "Connect" on the cluster to view ways to connect. These steps happen in MongoDB Atlas.